**I resumed a deferred session with `claude -p --resume` and my permission mode was gone. Shouldn't resume bring it back?**

Not automatically. To resume a deferred Claude Code session in plan mode, pass `--permission-prompt-tool` together with `--resume`, which lets Claude Code present the plan for approval. That requires Claude Code v2.1.246 or later, and resuming in plan mode with `-p` has further conditions.

No other stored permission mode is restored on a `-p` resume. The run begins in whichever mode a fresh `claude -p` run would begin in. If the session you deferred from a `PreToolUse` hook was started with `--permission-mode` or `--dangerously-skip-permissions`, include that flag again on the resume command.